A freelance developer has written three Python functions for a dog groomer's appointment assistant, but Claude only ever asks for the current time. Looking at the request, he sees that it includes just one schema.

With the Claude API, the tools list of a request tells Claude which tools are available, meaning which functions it can ask the application to run. To make several tools known, he passes all of their schemas together in that list. The Claude Academy course "Building with the Claude API" does this inside its `run_conversation` function, using the course's own `chat` helper:

```python
response = chat(messages, tools=[
    get_current_datetime_schema,
    add_duration_to_datetime_schema,
    set_reminder_schema
])
```

This tells Claude about all three tools it can use during the conversation. Each tool also needs a matching case in `run_tool`, the function that routes calls to their implementations.